To check the OAuth configuration of a Zoom Team Chat integration in production, compare two configured addresses with their expected values:

```
https://zoom.us/oauth/token
https://zoom.us/oauth/authorize
```

The first line is the token endpoint, and the second is the authorize URL for user OAuth. Confirming each of them is an item on the "Quick Prod Checklist" in the deployment troubleshooting guide that the partner-built Zoom plugin for Claude includes with its team-chat skill.